**Q: The Claude Console already has usage and cost pages. What do teams actually build with the Usage and Cost API?**

Five uses are common:

- **Daily usage reports** that follow trends in token consumption.
- **Cost attribution**, which allocates expenses by workspace for chargebacks.
- **Cache efficiency** work, which measures and optimizes prompt caching.
- **Budget monitoring**, with alerts when spending reaches a threshold.
- **CSV export** of reports for finance teams.

The data comes from `/v1/organizations/usage_report/messages` for tokens and `/v1/organizations/cost_report` for USD costs. The Claude Cookbook at https://platform.claude.com/cookbook has detailed implementations. This is a legacy API supported for Claude Console organizations, so a new integration should use the Usage and Cost Analytics API, which is in beta.